**`execution_time_exceeded` and the REPL cell limit**

`execution_time_exceeded` is the error that the Claude API code execution tool returns when a tool call runs past the maximum execution time. A further limit applies with programmatic tool calling, a capability that tool version `code_execution_20260120` adds from within the sandbox: each REPL cell also has a wall-clock limit of 90 seconds. Programmatic tool calling isn't available on Claude Haiku 4.5, where the newer tool versions behave like `code_execution_20250825`.